Section 2 of Anthropic's Linked Identity Terms sets the rules for Sign-In Data, such as a user's name and email address, in apps that use Sign in with Claude (beta). You must maintain a privacy policy that covers this data, and present that policy along with your own terms before you create an account for the user. Deletion is also required: remove Sign-In Data within 30 days after the user's account with you closes or at the user's request, unless law requires you to keep it.